Instead of a video file, Anouk's script for a sales-coaching team got back a response pointing somewhere else. Zoom recording download URLs may answer with an HTTP 301 or 302 redirect, and the API Architecture guide in the Zoom plugin's rest-api skill says clients must always follow redirects. With curl, that means the `-L` flag. In Node.js, `fetch` takes `redirect: 'follow'`:

```javascript
const response = await fetch(downloadUrl, {
  headers: { 'Authorization': `Bearer ${accessToken}` },
  redirect: 'follow'
});
```

In Python, `requests.get` takes `allow_redirects=True`. The guide notes that both `fetch` and `requests` follow redirects by default, so these options state the default explicitly. Anouk's shell script used plain curl, so adding `-L` was the change she needed, while still sending her Bearer token in the Authorization header.